**Network & I/O checks in performance-optimization.md**

`performance-optimization.md` appears in Anthropic's CLAUDE.md guide as an example of a Claude Code custom slash command, meaning a prompt kept in a markdown file for reuse. Its Network & I/O heading asks Claude to check five things, touching request batching, response caching, compression, CDN use and connection reuse:

```markdown
### Network & I/O
- Excessive API calls (missing request batching)
- No response caching strategy
- Large payloads without compression
- Missing CDN usage for static assets
- Lack of connection reuse
```